Lena manages a bakery and has a recipe-costing add-on sitting in her Claude list, yet Claude ignores it when she asks about ingredient costs. A friend's screenshot shows a button that her own screen doesn't seem to have.

The add-on is a skill, a directory of instructions, scripts, and resources, and Claude loads a skill for a matching task when it is turned on. The control differs from one list to another in claude.ai and the Claude desktop app. After reading the skill's `SKILL.md` and files, Lena selects **Turn on** or **Enable** on the skill's row or in its three-dot menu, whichever her list shows. She can also open the skill and use the switch or the **Enable** button at the top of its page, again whichever appears. The reading comes first because the instructions and scripts run as part of her conversation.